Dr. Okafor teaches evening language classes online and saves each session to the cloud. She wants Claude to list her saved sessions and then open one, and she needs to know which permissions her token must carry.

Two tools on the Zoom MCP server are involved, and each requires its own scope, meaning a specific permission attached to the access token. The troubleshooting guide of the partner-built Zoom plugin for Claude names them. The `recordings_list` tool requires `cloud_recording:read:list_user_recordings`. The `get_recording_resource` tool requires `cloud_recording:read:content`.

If listing fails on scope, she checks her token for `cloud_recording:read:list_user_recordings`. If the list appears but retrieving the recording fails on scope, the permission to check is `cloud_recording:read:content`. Doing both jobs takes a token with both scopes.